A banker running a sell-side M&A process needs to turn company information into a Confidential Information Memorandum (CIM) that is professional, investor-ready, consistently formatted and carried by a clear narrative. Anthropic's anthropics/financial-services repository on GitHub covers this job in its Investment Banking plugin, which lists the command `/cim [company]` for drafting the memorandum and includes a skill for structuring and drafting it. That skill is named cim-builder.